Most of the Admin API, though not the whole of it, can be called from the package that a project already uses for Claude Messages API requests. That package also works with Claude Managed Agents, the product for running agents in Anthropic's managed infrastructure. The package in question is Anthropic's client SDK for the project's language. A developer planning Admin API work should not assume that every part of it has SDK coverage.